An analyst at an insurance software vendor is building a Claude Code cost sheet and notices some rows labeled `subscription`. He assumes these show colleagues signed in through their claude.ai plans and prepares to report them as that group's usage.

That reading is wrong. In the Claude Code Analytics API, the Admin API report of daily Claude Code usage, `customer_type` gives the type of customer account and takes one of two values, `api` or `subscription`. Whichever value a record carries, it describes usage authenticated against the company's Claude Console organization. The label does not widen the scope of the report.

He should therefore present both kinds of row as Console organization usage, splitting by `customer_type` only as a dimension within it. Activity from people signed in with a Claude subscription plan is attributed to their claude.ai organization and is not returned by this API.